# Postmortem: a document-comparison bot hits fetch errors despite a token cap

**What happened.** Our bot uses the Claude Messages API with the web fetch tool, which retrieves webpages and PDFs by URL. Users upload PDFs and screenshots, then ask for a comparison with an online report. Late in long conversations, some fetches failed. The HTTP status was 200, with the error inside the result block:

```json
{
  "type": "web_fetch_tool_result",
  "tool_use_id": "srvtoolu_a93jad",
  "content": {
    "type": "web_fetch_tool_result_error",
    "error_code": "content_too_large"
  }
}
```

**Our wrong assumption.** We had set `max_content_tokens` and believed it bounded every fetch. That parameter truncates fetched text beyond an approximate token limit. It has no effect on binary content, PDFs included.

**Cause 1: PDFs.** A fetched PDF that would push the request past the PDF page or size limits produces `content_too_large`. The uploads were the hidden factor, because PDFs and images already present in the conversation count toward the same limits.

**Cause 2: an archive link.** One user pasted a link to a ZIP file. For content that is not text, HTML or PDF, the API estimates whether it fits in what remains of the context window, and the result can be `content_too_large` when it won't. Fetches made from dynamic filtering, where Claude runs code to filter content on `web_fetch_20260209` or later, are exempt from that check. Our bot used the basic `web_fetch_20250910`.

**Actions.**
- Remove earlier PDFs and images that are no longer needed before retrying, which can let the fetch succeed.
- Keep `max_content_tokens` for long text pages, allowing for small variation in input tokens.